**Who may manage Claude's configuration in a Slack channel?**

An org owner or admin can assign an organization member to manage the Claude-in-Slack configuration of a single Slack channel, and can later take the assignment away. Each action appears in the Compliance API activity feed. The member is identified by a tagged ID in `user_id` and the channel by `slack_channel_id`, alongside `slack_team_id`. The assignment is recorded against the channel's Claude agent, whose cagt_... ID is in `agent_id`. An assignment has the type `ccr_channel_manager_added`; its removal has the type `ccr_channel_manager_removed`.